**Before a load test I want our actual Claude API limits, not the generic published ones. Is there a page for that?**

Open the Rate limits page in the Claude Console, at `platform.claude.com/spending/rate-limits`. It shows your organization's usage tier (the level that defines its limits) along with the limits currently in effect. Limits are set at the organization level, so that is the scope of what you see. One caveat concerns the tier label. On Claude Platform on AWS and on Claude Models on Google Cloud (Anthropic managed), the page displays **Custom tier** for every organization, whatever usage tier it is really on. On those two platforms, don't read the label as your actual tier.